**Q: My job runs at five past each hour and stores the previous hour's Claude token totals. When I recheck later, the numbers have grown. Bug?**

No, the job is reading too early. In the legacy Usage and Cost API for Claude Console organizations, usage typically shows up within about 30 minutes after a request completes, and sometimes takes longer. A time bucket (a `1m`, `1h` or `1d` interval) is returned only once it has ended, so the current UTC minute, hour or day never appears. A bucket that closed within roughly the last 30 minutes can still be partial or empty while its usage arrives.

At five past, your hour is in that state. Run the job later, or fetch recent buckets again and overwrite the stored totals.